An administrator at a publishing house removed web search from the Claude tab only, yet a few editors can still search there, and a developer working in a terminal sees no change. Version support explains both. In Claude Desktop on third-party (3P), a `disabledBuiltinTools` entry written as an object, such as `{ "tool": "WebSearch", "surfaces": ["claude"] }`, requires Claude Desktop 19.9903.0 or later. An earlier version skips the object, and the tool stays on in every part of the app. Objects belong in the configuration only after devices run that release.

Where developers sign in to the Enterprise Admin Console organization from Claude Code, Claude Code 2.1.358 and earlier in a terminal skip every object too. Removing the tool there means listing its plain name, `"WebSearch"`, which removes it everywhere, not just in one part.